# How to resize the workspace VM disk in Claude Desktop (3P)

On third-party (3P) deployments, Claude Desktop gives each user a disk in the workspace virtual machine (VM) for Claude's working files. The managed-configuration key `workspaceVmDiskSizeGB` sets its size. It is an integer from 10 to 100 GB, available since version 19.9903.0, and an unset key means 10.

1. **Check which name your versions read.** Before Claude Desktop 19.28495.0, the key is called `coworkVmDiskSizeGB`. Later versions read both names.

2. **Budget the space.** Allow for the full configured size on every device and in backups. Deleting files may not give space back to the device. On Windows with under 20 GB free, restarting Claude a few times can free it.

3. **Set the value.**

   ```json
   {
     "workspaceVmDiskSizeGB": 30
   }
   ```

4. **Wait for the next VM start.** An existing disk keeps its files. It grows the next time the VM starts while the device has at least 5 GB free.

5. **Watch devices that are low on space.** With under 5 GB free, the app may clear the caches of idle tasks and old temporary files.

**Reversing the change.** A lower number never shrinks a disk that already exists, so pick the increase carefully. If you want the app to stop enlarging disks, set the key to `10`. Deleting the key from your configuration has a further effect: it also turns off space reclaiming.